On his first day with a fitness studio's app team, a backend engineer is asked to fill in two blank signing credentials for the studio's iPhone video classes. He does not know where Zoom keeps them.

The iOS Meeting SDK reference in the partner-built Zoom plugin, part of Anthropic's anthropics/knowledge-work-plugins repository, covers both. `ZOOM_SDK_KEY` is the SDK signing identity, and `ZOOM_SDK_SECRET` is the server-side signing secret. Each one is marked as required, and the two share a location:

```
Zoom Marketplace -> Meeting SDK app -> App Credentials
```

He opens Zoom Marketplace, selects the Meeting SDK app and copies both values from App Credentials. The reference says to keep secrets server-side only, so he stores `ZOOM_SDK_SECRET` on the server and leaves it out of the iPhone app.